Detecting a refusal in the Claude Python SDK means confirming that `response.stop_details` is present and that its `type` equals `"refusal"`. From there, the identical messages can go to a second model along with the token, if one was returned:

```python
shared = dict(
    max_tokens=1024,
    cache_control={"type": "ephemeral"},
    messages=messages,
    betas=["fallback-credit-2026-07-01"],
)
response = client.beta.messages.create(model="claude-opus-5-5", **shared)
details = response.stop_details
if details and details.type == "refusal":
    token = details.fallback_credit_token
    response = client.beta.messages.create(
        model="claude-opus-4-8",
        fallback_credit_token=token or anthropic.omit,
        **shared,
    )
```

Sent within 5 minutes, this retry is the basic pattern for fallback credit, a Messages API beta.